**Decision guide: what the May 28, 2026 fast mode change asks of you**

Anthropic's fast mode runs a Claude model above its normal speed. A changelog entry dated May 28, 2026, and labeled Beta, added one model to fast mode, deprecated another and changed a default in Claude Code. The right response depends on how you use the feature.

**Your fast mode requests target Claude Opus 4.6.** You need to move them. Anthropic deprecated fast mode for Opus 4.6 and named two destinations for those requests: Claude Opus 4.8 and Claude Opus 4.7. The deprecation that Anthropic stated concerns fast mode for Opus 4.6 specifically.

**You are considering Claude Opus 4.8 as the destination.** Fast mode support for this model was the new addition in the announcement, and Anthropic reported that it runs Opus 4.8 at 2.5 times the model's normal speed. Take its status into account: when announced, it was a research preview.

**You reach Claude through something other than the Claude API.** Anthropic said that, for the time being, fast mode for Opus 4.8 was only on the Claude API. That limit describes the situation on May 28, 2026.

**You type `/fast` in Claude Code.** The command's default model became Claude Opus 4.8 as of the announcement, so Opus 4.8 is the model that `/fast` runs on by default.